A senior mark that is not plainly famous nationally makes a dilution claim a stretch, and Claude is told to flag it that way. The threshold is fame among the general consuming public, which a niche-famous mark does not meet, with *Starbucks Corp. v. Wolfe's Borough Coffee, Inc.*, 588 F.3d 97 (2d Cir. 2009) given as a representative case. The analysis applies the federal TDRA, 15 U.S.C. § 1125(c), plus any applicable state statute. This guidance comes from `infringement-triage`, a skill in Anthropic's claude-for-legal ip-legal plugin.